**We run many Linux SSH hosts, and some logins land in containers. Can `/usr/libexec/claude-desktop-ssh` be one network share that they all mount?**

No. That folder holds the preinstalled remote server and Claude Code that Claude Desktop runs for SSH remote sessions when `sshHostProgramsPreinstalled` is `true`, and it must be on the machine's own disk or in the container's image. A network share doesn't meet the condition.

For the hosts where SSH logins start in a container, install both files in that container's image. Verify the location yourself, because Claude Desktop doesn't find every fault. If the condition isn't met, users can get the card "Ask your admin to check Claude's installation".